**Embedding model: what goes in, what comes out?**

Text goes in, and a long list of numbers comes out. That list is the text embedding, a numerical representation of the meaning of the input. Each number in it ranges from -1 to +1, and the numbers represent different qualities or features of the text you supplied.

As an illustration, embedding the first chunk of a report with VoyageAI's `voyage-3-large` model gave a long list of decimals beginning with -0.054 and 0.015. If you're building a RAG (retrieval-augmented generation) pipeline alongside the Claude API, note that Anthropic doesn't currently provide embedding generation, so a separate provider such as VoyageAI produces these lists.